**Support reply: "My reasoning box sits empty for a while, then fills all at once"**

Thanks for sending the details of your Python app. You stream from the Claude API with `claude-sonnet-5-6` and `display` set to `"summarized"` in the `thinking` parameter, which asks for a summary of Claude's thinking ahead of the answer. The behavior you describe is expected, and two things contribute to it.

The first is specific to your model. On Claude Sonnet 5.6, and also on Claude Opus 5.6, the summary is sent after the reasoning has ended. Your loop has nothing to print until then, so the box fills only after a pause.

The second applies to streamed thinking in general: it can come through in large chunks with gaps in between, so an uneven flow doesn't indicate a fault.

Your routing code is correct as written. Inside a `content_block_delta` event you check the delta's type and read a different field for each:

```python
delta = event.delta
match delta.type:
    case "thinking_delta":
        print(delta.thinking, end="", flush=True)
    case "text_delta":
        print(delta.text, end="", flush=True)
```

Summary content travels in `thinking_delta` as `delta.thinking`, and the answer travels in `text_delta` as `delta.text`. No change to these branches will make a late summary appear sooner.

For the empty stretch, the feature to use is thinking titles. They let an application show status during the pause before the late summary arrives on Claude Opus 5.6 and Claude Sonnet 5.6.